**plan-zoom-product and ambiguous requests**

The `plan-zoom-product` skill in the partner-built Zoom plugin for Claude recommends a Zoom surface, such as Webhooks or the Video SDK, for a use case. Step three of its workflow handles unclear requests: "If the request is ambiguous, ask one short clarifier before locking the recommendation." The instruction is conditional, applying when the request is ambiguous, and it calls for a single brief question. It sits after identifying the goal and classifying the problem, and before the primary surface is recommended.